Advisors whose portfolio accounting runs in Orion Connect and whose client relationships are kept in the Redtail CRM can reach both systems from a Claude conversation. The stated aim is to get from a question to its answer without leaving that conversation. Both products belong to Orion, and the piece that links them to Claude is the Orion plugin, which Orion Advisor Solutions lists in the Claude marketplace.